At a catering company, a PHP ordering site lets Claude look up menus through function calls. The night-shift administrator wants to try the same thing from a terminal with plain cURL and asks Claude Code for the helper that the PHP developer used.

That helper is the tool runner, a beta feature. The `claude-api` skill, an Agent Skill bundled with Claude Code that supplies Claude API reference material, covers the tool runner for seven languages: Python, TypeScript, C#, Go, Java, PHP and Ruby. For cURL the tool runner is not applicable.

cURL is still a supported language in every other respect. The skill covers the Messages API for all eight languages, and it covers Claude Managed Agents (beta), Anthropic-hosted stateful agents, for all eight as well. The administrator can get cURL material for either surface, just not a tool runner.